**Making Claude handle tagged requests in a Slack channel**

Suppose a team wants every tagged request checked for duplicates, answered when an answer exists, and otherwise sent to its owner with a one-line summary. Claude Tag has to be present first, so run `/invite @Claude` when it is absent. One pasted message then describes the job:

```text
@Claude remember for this channel: when someone tags you on a request, check whether it duplicates something already reported, answer it directly if the answer exists, and otherwise route it to the right owner with a one-line summary. Track recurring themes.
```

That message gives the channel its standing role, the first step of Claude Tag triage setup.